A `self_hosted` environment in Claude Managed Agents is served by prebuilt workers, which are processes on your own hosts that claim work from the environment's queue and handle its sessions. The workers come in two forms: the `ant` CLI worker, started with commands such as `ant beta:worker poll`, and SDK helpers for Python, TypeScript and Go. Managed Agents is a beta feature that uses the beta header `managed-agents-2026-04-01`, and its beta is offered on the Claude API and on Claude Platform on AWS.